A developer embedding Claude Code in an internal support tool through the Agent SDK wants to restrict where HTTP hooks can point. He placed his list of permitted URL patterns in the SDK's `managedSettings` option, yet hooks aimed at unlisted addresses were not stopped.

The key, `allowedHttpHookUrls`, is the right one, but it is in the wrong option. When an `allowedHttpHookUrls` list with entries arrives through the Agent SDK's `managedSettings` option, Claude Code ignores it. The list should go in the SDK's `settings` option instead, with a value such as:

```json
{
  "allowedHttpHookUrls": ["https://hooks.example.com/*", "http://localhost:*"]
}
```

Here `*` is a wildcard. Claude Code runs a covered hook only if its URL matches a pattern in the list merged across settings files. Covering hooks that the organization itself deploys calls for setting the key in managed settings.